**Do parallel tool calls arrive in the order the code created them?**

*I've been assuming the first Tool Use block matches the first item in the list Claude's script loops over. Safe assumption?*

It is not safe. With Programmatic Tool Calling (PTC) on the Claude API, Claude's code runs in the code execution environment and can launch tool calls in parallel, and those calls do not necessarily appear in the order the code created them. The Claude Cookbook's Python example from November 24, 2025 shows this. The code that claude-sonnet-4-6 wrote listed the IDs as:

```python
exceeded_ids = ['ENG001', 'ENG003', 'ENG007']
```

It ran the `get_custom_budget` calls through `asyncio.gather`, and the Tool Use blocks came back as ENG003, ENG001, ENG007. Each block carries its own `toolu_` ID and JSON input, so read those to see which call it is.